**A training report without the email survey**

Each quarter, a learning coordinator at an engineering consultancy emails the staff to ask who has signed up for training. Half of them never reply. She asks a colleague who writes Python whether the sign-ups can be pulled automatically.

For Academy enrollments, they can. The Anthropic Python SDK lists an organization's enrollments with `client.organization.academy.enrollments.list(**params)`, where `**params` stands for request parameters passed as keyword arguments.

```python
# client is the Anthropic Python SDK client
enrollments = client.organization.academy.enrollments.list()
```

The method calls GET /v1/organizations/academy/enrollments and returns `SyncPageCursor[AcademyEnrollment]`, a paginated result made up of `AcademyEnrollment` objects. It sits in the `client.organization` namespace, under `academy` and then `enrollments`, and the path has no ID to fill in. The colleague builds the quarterly report from the returned records.